**The `spoke` flag in the quiet-agent reminder loop**

In Anthropic's Python example of reminding a quiet agent on the Claude API (beta, with thinking `display` set to `"updates"`), `spoke` records whether a step showed the user anything. A non-empty `text` block or a non-empty `thinking` block sets it. When it is true, the counters `quiet_steps` and `reminders` return to 0. When it is false, `quiet_steps` grows by 1.

```python
spoke = False
for block in response.content:
    match block.type:
        case "text" if block.text:
            spoke = True
        case "thinking" if block.thinking:
            spoke = True

if spoke:
    quiet_steps = reminders = 0
else:
    quiet_steps += 1
```